**How do I switch off artifacts org-wide?**

*Team plan. I want Claude Code to stop publishing pages to claude.ai for everyone.*

Have an Owner open **Organization settings > Artifacts** in claude.ai and flip the **Artifacts** toggle. That one toggle enables or disables artifacts, the interactive web pages Claude Code publishes from a session, for the whole organization on both Team and Enterprise plans. They start out on by default on those plans, except in organizations that use customer-managed encryption keys (CMEK), where they are off until an Owner turns them on. When artifacts aren't available, Claude Code writes a local HTML file or says that it cannot publish.